**Q: What do I need to build on my website's login page so people can come in with their Claude account?**

Put a Claude sign-in button on the login page. That is the entry point for Sign in with Claude, a beta feature, when the user starts from your product.

Each time someone clicks the button, your app does three things. It sends the user to Claude. It takes the code that comes back and exchanges it for an ID token, the signed token holding the details the user approved. Then it looks up the matching account in your system, or creates one if the person is new.